**Box integration credentials for Claude Desktop on third-party inference**

Integration credentials for the Box MCP server are the client ID and client secret that Claude Desktop on third-party inference uses to connect to Box. Creating them is the first setup step. An admin works in the Box Admin Console, follows Box's remote MCP server guide at https://developer.box.com/guides/box-mcp/remote, and enters `http://127.0.0.1:53280/callback` as the redirect URI. Box generates the client ID and client secret, and the admin copies both.